Guaranteed deletion of an uploaded file is not something to infer from an expiry time in the Claude Files API. Developers who plan data handling around expiring files should first consult the File expiration topic at `https://platform.claude.com/docs/en/build-with-claude/files.md`. This caution covers the expiry that PHP code sets on upload, using Anthropic PHP SDK 0.43.0 or later without a beta header, through the `expiresInSeconds` parameter of `$client->files->upload()`.